Gustavo runs operations for a small game studio. He has written a shell command to drop a departed artist from one of the studio's workspaces, and the URL is ready, but he has not worked out how to pass his credentials along with the request.

He is calling Delete Workspace Member, a beta organization endpoint in the Claude API. Anthropic's reference example for it authenticates with an `Authorization` header that holds the word `Bearer` followed by the key, read from the environment variable `ANTHROPIC_API_KEY`:

```bash
curl https://api.anthropic.com/v1/organizations/workspaces/$WORKSPACE_ID/members/$USER_ID \
    -X DELETE \
    -H 'anthropic-version: 2026-10-21' \
    -H "Authorization: Bearer $ANTHROPIC_API_KEY"
```

Gustavo sets `ANTHROPIC_API_KEY` in his shell and copies the last line into his command. He keeps the double quotes around `Authorization: Bearer $ANTHROPIC_API_KEY`, which let the shell substitute the key's value before curl sends the header.